**`client.messages().batches()` in the Anthropic Rust SDK**

`client.messages().batches()` groups the methods that manage message batches in the Anthropic Rust SDK. Three of them return a `MessageBatch`: `create`, `retrieve` and `cancel`. `list` returns `Page<MessageBatch>`, and `delete` returns `DeletedMessageBatch`. Each method has its own params struct and endpoint.

| Method | Endpoint |
| --- | --- |
| `create(BatchCreateParams)` | `POST /v1/messages/batches` |
| `retrieve(BatchRetrieveParams)` | `GET /v1/messages/batches/{message_batch_id}` |
| `cancel(BatchCancelParams)` | `POST /v1/messages/batches/{message_batch_id}/cancel` |
| `list(BatchListParams)` | `GET /v1/messages/batches` |
| `delete(BatchDeleteParams)` | `DELETE /v1/messages/batches/{message_batch_id}` |